By the time a pharmacy-exam study tool needed a backup for declined requests, its Claude API calls already used several other platform features. The developer's worry is that adding one more option could change how the existing ones behave.

The option being added is server-side fallback, requested through the `fallbacks` field, which lets a fallback model take over a refused request. How `fallbacks` works together with other features is documented behavior on the Claude API, so trial and error is unnecessary. The developer writes down every feature that the study tool's requests use and checks them against the Server-side fallback requests reference. The same reference holds the rules for the `fallbacks` field itself and explains how each attempt's settings resolve.